Copying Anthropic's price list into a budget sheet seemed harmless to a developer whose Claude-powered sports-recap writer is served through Vertex. The token counts in the sheet were measured correctly from a small trial run, yet the dollar total rests on the wrong rates.

The dollar cost of a full eval run is tokens multiplied by the per-token prices of the provider that the app actually uses. First-party Claude API pricing applies only to first-party use. An app on Vertex, Bedrock or another provider needs that provider's rate card. The Current Models table in the Claude API skill is first-party pricing as well, so it doesn't cover this app.

The developer obtains the Vertex rate card, keeps the token counts from the trial run's `usage` data, and recomputes the total at those prices.